When an integration built on the Zoom Meeting SDK for Web misbehaves and the cause is unclear, five checks come before anything else. Errors in the browser console are read first. Next, the signature is confirmed to be valid and unexpired, the COOP/COEP response headers that HD features depend on are inspected, and the SDK version is confirmed as a supported one. Testing starts in Chrome or Edge, described as the most compatible browsers. This sequence is the "Quick Diagnostic Workflow" in the common-issues guide of the Zoom plugin for Claude, found at `partner-built/zoom-plugin` in the anthropics/knowledge-work-plugins repository on GitHub.